A market-research agent built on Claude Managed Agents used to read pages across the web. Its cloud environment has `limited` networking with only a couple of hosts listed. Now its searches come back thin and some page fetches fail.

Since October 7, 2026, a cloud environment with `limited` networking applies its `allowed_hosts` list to the `web_search` and `web_fetch` tools. The effects are as follows:

- A `web_fetch` call for a URL on an unmatched host returns a `url_not_allowed` error result to the agent.
- `web_search` omits results from unmatched hosts.
- When `allowed_hosts` lists no hosts, neither tool returns a page or a search result.

To restore a source, the developer adds its host to `allowed_hosts`, which also opens that host to the sandbox. Environments with `unrestricted` networking and self-hosted environments do not limit these two tools.